**Suppose I get the Claude Financial Data Analyst running. What would I actually do with it day to day?**

The README for this Anthropic quickstart groups the assistant's financial work into three kinds of task. Data extraction and analysis comes first: you upload financial documents, extract key metrics, and analyze trends and patterns. Visualization creation is the second, covering generating charts from the data, customizing those visualizations and comparing multiple metrics. The third is interactive analysis, in which you ask questions about the data, request specific visualizations and get detailed explanations. All of it happens through chat, since the Claude Financial Data Analyst combines Claude with interactive charts in a Next.js app.